**Worked Example: Checking Dependencies with Sourcegraph in Claude Code**

Suppose a developer wants to remove a deprecated function called `handleAuth` and needs to know where it is still used. The developer has the Sourcegraph plugin for Claude Code, which links to their Sourcegraph instance via MCP. That link supplies semantic search, keyword/regex search, commit and diff history, symbol navigation, reference tracing and Sourcegraph's Deep Search, all from the terminal.

Setup comes first. The developer sets the environment variables `SOURCEGRAPH_ENDPOINT` and `SOURCEGRAPH_ACCESS_TOKEN` before trying anything else.

The question itself can be typed as a plain-language prompt, with no slash command. This one is taken from the plugin's marketplace listing:

```
Search for all uses of the deprecated handleAuth function and show me which repos still depend on it.
```

A slash command is the other route. `/sourcegraph:sg-search` runs a Sourcegraph search from either natural language or keyword syntax. The listing illustrates it with a similar question about a different function: "find all callers of parseConfig across our Go services".

Neighboring questions can be asked in the same conversational way. The listing shows two more prompts, one about history and one about a type's definition and references:

```
Find recent commits that modified database migration files across all backend repos.
```

```
Trace where the UserSession type is defined and list every file that references it.
```